# Tracing the active tab through a price comparison

In the browser use tool (`browser_toolset_20260801`), Claude's calls run in a browser that your application operates through its executor, the code that performs each call. Four member tools manage tabs. This trace follows a session that starts with a single tab, `tab-1`.

| Step | Call | Input | Open tabs afterward | Active tab |
| --- | --- | --- | --- | --- |
| 1 | `new_tab` | none | `tab-1`, `tab-2` | `tab-2` |
| 2 | `list_tabs` | none | `tab-1`, `tab-2` | `tab-2` |
| 3 | `switch_tab` | `tab_id`: `tab-1` | `tab-1`, `tab-2` | `tab-1` |
| 4 | `close_tab` | `tab_id`: `tab-2` | `tab-1` | `tab-1` |

Steps 1 and 3 move the active tab. A tab opened by `new_tab` becomes active at once, and `switch_tab` activates whichever tab its mandatory `tab_id` names. Step 2 only reports the inventory. Step 4 also has to carry a `tab_id`.

Every successful step is answered the same way, with exactly one `browser_state` block and neither text nor an image beside it. After step 3 the block reads:

```json
{
  "type": "browser_state",
  "tabs": [
    { "tab_id": "tab-1", "title": "Store A", "url": "https://example.com/a", "active": true },
    { "tab_id": "tab-2", "title": "Store B", "url": "https://example.com/b" }
  ]
}
```

Now suppose the same executor has no low-level pointer or key-hold control. Its toolset entry sets `left_mouse_down`, `left_mouse_up` and `hold_key` to `{"enabled": false}` in `configs`, which removes the three from the definition that Claude receives. A fifth step calling `hold_key` can't be ruled out, because disabling a member doesn't guarantee that Claude never names it. The executor answers that call with an error result.